An IT administrator at a frozen foods company reviews each add-on before staff connect it to Claude. For the one that handles shoppers' shared retail purchases, he wants a list of the tools whose names point to creating, deleting, disconnecting or inviting.

Subtotal: For Brands, the Claude plugin for verified purchase history that consumers choose to share through Subtotal, includes these tools:

```
create_flow
create_link_token
create_product_group
create_webhook
delete_product_group
delete_simulated_connection
delete_webhook
disconnect_connection
invite_team_member
```

The names line up with the management tasks that the plugin's listing describes: managing product groups, Link tokens, webhooks, flows and team invites, and disconnecting a connection. The listing also says that tools which change the account are marked as write actions, and that tools which remove or overwrite something are marked as destructive, so he can check each tool's marking during his review.